Bench scientists, bioinformaticians and regulatory specialists appear in Anthropic's Enterprise AI Transformation Guide for Life Sciences as members of the stakeholder coalition, the set of groups whose support an organization must secure for AI adoption. They are listed alongside executive, scientific, clinical, regulatory and IT leaders and the compliance and quality teams. The guide includes them because they will ultimately decide whether AI tools succeed or fail.